`anthropic.test` is the name of the test span used to verify a Claude OpenTelemetry destination. To send it, click **Send test** on the destination's page in the Claude Console, which opens after you save the destination. A message then reports either that the destination received the test span or how the delivery failed. Finish by looking for `anthropic.test` in your observability platform.